# How to research trial precedents for a new chemical entity with the clinical-trial-protocol skill

These steps follow the instructions that the clinical-trial-protocol skill, in Anthropic's anthropics/healthcare GitHub repository, gives Claude for a new chemical entity, which it assigns to the NDA (new drug application) research track.

1. **Look for precedents.** Query Drugs@FDA and ClinicalTrials.gov for earlier work on the same condition or mechanism of action.

2. **Pull the shape of approved programs.** Note Phase 1, 2 and 3 study designs for similar indications, the size required of the safety database, the number of pivotal trials, common primary and secondary endpoints, and special population studies (pediatric, geriatric, and renal or hepatic impairment). The skill's typical figures are two adequate and well-controlled Phase 3 trials and, for chronic-use drugs, 1500+ patients in the safety database.

3. **Search for similar trials.** The ClinicalTrials.gov MCP Server provides `search_clinical_trials`, with these parameters:

| Parameter | Values |
|---|---|
| condition, intervention, sponsor, location | search terms |
| status | "recruiting", "active", "completed", "all" |
| phase | "1", "2", "3", "4" |
| max_results | default 25, max 100 |

4. **Open individual trials.** Pass an nct_id such as "NCT04267848" to `get_trial_details`, which returns eligibility, outcomes, design and contacts.

5. **Extract comparable fields.** For each trial, capture whether it is an RCT, single-arm or crossover study, along with its phase, sample size, endpoints (primary and secondary), duration, inclusion/exclusion criteria, comparator, and status or results.

6. **Keep the user informed.** Claude reports both the searches and the review of trial details. The skill's format for a database query is:

```
🔍 Searching [DATABASE] for [terms]...
```

The resulting protocol is preliminary and requires professional consultation.